**Our plugin marketplace repo lives on Azure DevOps. I assumed only GitHub counts as "public" for the pinning rules. Right?**

No, Azure DevOps counts too. Claude Desktop on 3P regards ten code hosts as public: `github.com`, `gitlab.com`, `bitbucket.org`, `dev.azure.com`, `visualstudio.com`, `codeberg.org`, `sr.ht`, `gitea.com`, `gitee.com`, and `huggingface.co`. Their subdomains are included.

This matters for automatic installation. A git marketplace on one of these hosts generally needs a pin, meaning a full commit SHA in `ref`, if the repository is public or the entry has no credential. Otherwise it behaves as `"available"`. A private repository with a `"userGit"` or `"credentialHelper"` credential can remain unpinned.